On Amazon Bedrock, a company offering Enterprise Frontier Safeguards (EFS) watches for new Safety Cases (reports of possible misuse) with S3 event notifications, receives those Cases purely as files, and configures storage through AWS. It uses the end customer's project where a workspace with EFS on is mentioned, and it drops the project from requests where a workspace without EFS is mentioned. These five substitutions are needed because the related EFS documentation pages describe Claude Platform and not Bedrock.